**REVIEW.md (anthropic-sdk-csharp): JsonObject edits and string-key reads**

`REVIEW.md` in anthropics/anthropic-sdk-csharp tells reviewers not to report `JsonObject` reads and edits of wire events in `src/Anthropic/Helpers/Fallbacks`, which keep fields the current version does not model. It also permits reading a field through `RawData`, `TryGetProperty` or another string key, under two conditions. The generated property would throw `AnthropicInvalidDataException` on an absent, malformed or unknown value, and the code must not throw, as with streaming, middleware or fallback code.